**Redeploying a profile doesn't undo a move to the admin console**

An admin who pushes the same managed profile to a Claude Desktop device a second time will find that the device ignores it as its main configuration if the user has already moved to the console. Only the return-to-MDM procedure brings devices back by profile: for MDM or bootstrap delivery, that means the earlier profile with `deploymentMode` set to `3p` and `disableDeploymentModeChooser` set to `true`. Short of that, or of the user signing out or switching away, every launch continues on the Enterprise Admin Console's configuration.